**Q: I own one Java app and one Go app, and neither constructs `MessageParam` by hand. Does the per-role split in the new Claude SDKs force edits?**

Not if both stick to the unchanged helpers. The SDK versions for API version `2026-10-21` turn `MessageParam` into a union with one type per role, but these calls behave as before.

Java v3:
- `addUserMessage`, `addAssistantMessage`, and `addSystemMessage` when given a `String`
- `addMessage` when given a `Message` or a `MessageParam`
- `Message.toParam()`

Go v2:
- `NewUserMessage`, `NewAssistantMessage`, and `NewBetaUserMessage`
- the `ToParam` methods of `Message` and `BetaMessage`

Check for calls outside those lists. Java's methods that take lists of content blocks were renamed, and Go's `NewBetaSystemMessage` takes a different block type. Other upgrade changes, such as removed sampling parameters, still apply.